**Post-incident review: four surprises after a TypeScript report generator adopted Claude Sonnet 5**

*Background.* The generator was written for a Claude model that leaves thinking off until a request sets the `thinking` parameter. It never set that parameter, so it never saw a thinking block. Claude 5 and later models, Claude Sonnet 5 among them, think by default, and the unchanged code began receiving reasoning it had not been written to handle.

*Surprise 1: missing report text.* The code read the answer like this:

```typescript
const report = message.content[0].text;
```

In a response that includes thinking, the first element is a `thinking` block, which has no `text` field. The fix selects by `type`:

```typescript
const textBlocks = message.content.filter((b) => b.type === "text");
```

*Surprise 2: truncated reports.* Difficult jobs ended with a `stop_reason` of `max_tokens`. That limit covers thinking and visible text combined, and it had been sized for the report alone. The team raised it for jobs that benefit from reasoning and lowered effort (the setting for how much Claude reasons) for jobs that do not.

*Surprise 3: rejected calls.* With the larger `max_tokens`, the SDK declined to send some requests. A Claude SDK can refuse a non-streaming request that might run past 10 minutes, and each SDK has its own threshold. The team switched to streaming and used the SDK's helper to collect the final message.

*Surprise 4: a larger bill.* Thinking is charged as output, so the generator was now paying for it. The team lowered effort and recorded `usage.output_tokens_details.thinking_tokens` on either side of the change to measure the result.